**Decision guide: what `/pre-meeting` writes when a value is missing**

Anthropic's Claude for Financial Advisors plugin includes `/pre-meeting`, a skill that assembles a client review prep doc from connected systems (connectors). The skill gives Claude fixed wording for each kind of gap.

**No system returned tenure, last review date or risk profile?** The Client Snapshot row, which sits alongside household and AUM, reads "— pending [connector]". Holdings are never used to guess a risk profile or a figure.

**A return, benchmark return, target or current weight did not come back?** The Portfolio Review cell reads "— pending [connector]". Because the +/- and Drift cells are simply the difference of the two quoted figures next to them, and are the only derived values in those tables, they take the same label when an input is missing. Estimates and blanks that look like zero are both ruled out.

**The system did not say whether returns are net or gross?** The fee basis reads "— basis not stated by [connector]".

**An action item from the last meeting has no confirmed status?** In Since We Last Met, which lists these items with assignees alongside notable correspondence, it is marked "unknown — pending CRM". Only the CRM's own task list can confirm "done"; a meeting-notes tool that does not report completion cannot.

**A new next step has no owner or due date?** In the draft Action Items, the field reads "— confirm in meeting", never a name or date Claude picked.

Entries that are present must also be traceable. Each item in Relationship Signals, whether a client concern, sentiment, life event, upcoming personal date or proactive talking point, is cited to where it came from.